Event deduplication is the technique for reconnecting to a Claude Managed Agents session in the middle of its run with the PHP SDK, where Managed Agents calls sit under `$client->beta`. A session is one running use of an agent, and it reports progress as events that each carry an `id`. After a reconnect, the application lists the session's past events and records their IDs. It then tails the live stream and skips every event whose ID is already recorded, so no event is handled twice.

```php
$seenEventIds = [];
foreach ($client->beta->sessions->events->list($session->id)->pagingEachItem() as $event) {
    $seenEventIds[$event->id] = true;
}
```